# How Replay Theater diffs Edit, Write and MultiEdit calls

Replay Theater is a Claude Code mod (a plugin with a hooks module that can draw its own interface) in the anthropics/claude-code-playground repository. It records the file edits Claude makes during a turn and shows them afterwards, one diff per step. The way it builds a diff depends on which tool made the edit.

| Tool | What is compared | Limits |
|---|---|---|
| Edit | `old_string` against `new_string` | The diff covers those two strings, not the whole file, and the file's line numbers aren't shown. |
| Write | The old text, read from disk just before the write, against the new text | A file over 400 lines appears as all removed, then all added, with no line matching. |
| MultiEdit | One step for each edit | The path is untested. Claude Code 2.1.280 has no MultiEdit tool, and the mod handles it for builds that do have one. |

The practical difference lies in where the "before" text comes from. An Edit step takes it from the tool call's `old_string`, while a Write step takes it from the file on disk at the moment before the write happens.

All steps share the same display rules. A step shows up to 12 lines of diff, and anything beyond that is summarized as "… N more lines". Lines that did not change are kept only where they sit next to a change, and a skipped run of them is drawn as "⋯". A large Write is therefore visible only in part, however much of the file it replaced.